**What does the `anthropic_beta_claude_tag_bundle_target` resource in the Anthropic Terraform provider actually represent?**

It represents a single attachment: one Bundle attached to one Slack channel, or one Bundle attached to one Slack workspace. That pairing is called a Bundle Target. The resource holds the link between the two sides, with the Bundle named by its identifier and the destination named by a channel or workspace identifier. Slack channels and Slack workspaces are the two kinds of target today, and the provider's documentation notes that more types of target can be added. The Anthropic Terraform provider is public beta pre-release software, so breaking changes may require updates to your configuration.